**PDF form filling workflow (Agent Skills with code)**

The PDF form filling workflow is an example Agent Skill procedure that gives Claude the exact command for each Python script step.

1. Analyze the form, which saves fields and their locations to `fields.json`: `python scripts/analyze_form.py input.pdf`
2. Edit `fields.json` to add values for each field.
3. Validate the mapping and fix any errors before continuing: `python scripts/validate_fields.py fields.json`
4. Fill the form: `python scripts/fill_form.py input.pdf fields.json output.pdf`
5. Verify the output: `python scripts/verify_output.py output.pdf`

The scripts are bundled in the Skill's `scripts/` directory.